# Code review: duplicate handling in an MCP Events poll client

The TypeScript below belongs to a client for the MCP Events extension (SEP-3415, Final, created 2026-10-05; the current specification governs later changes). It filters the events returned by `events/poll`.

```typescript
const seen = new Set<string>(); // shared by every subscription

function isNew(event: { eventId: string }): boolean {
  if (seen.has(event.eventId)) return false;
  seen.add(event.eventId);
  return true;
}
```

**Blocking: the set is global.** Deduplication by `eventId` applies within a single subscription, identified by its `name` and `arguments`, regardless of delivery mode. A message can match both "messages in this channel" and "messages from this person". It then reaches each subscription with an identical `eventId`, and both deliveries are legitimate. This code drops the second one. Pass in one set per subscription:

```typescript
function isNew(seenForSubscription: Set<string>, event: { eventId: string }): boolean {
  if (seenForSubscription.has(event.eventId)) return false;
  seenForSubscription.add(event.eventId);
  return true;
}
```

Repeats inside one subscription, for instance across polls after a crash and restart, are what the check should catch.

**Question for the server team: where does `eventId` come from?** If the upstream offers a stable ID (a Gmail message ID, Kafka offset, GitHub delivery GUID or Stripe `evt_*`), the server SHOULD send that value, so that a webhook emit and a poll backfill of one event match. The server SDK generates an ID only when the author omits it.

**Blocking: polling was proposed as a model tool.** `events/poll` is a protocol-level operation, not an LLM tool call. The client SDK sends `{name, arguments, cursor}` at the interval the server recommends in `nextPollMs` and gets back `{events[], cursor, truncated, hasMore, nextPollMs}`. Invoke the LLM only when `events[]` has entries.